**We run Managed Agents through Claude Platform on AWS. Which URL streams a session's events, and where do I specify the region?**

The region goes into the hostname itself. On Claude Platform on AWS, the beta Stream Events endpoint is reached with a GET request to:

```
https://aws-external-anthropic.$AWS_REGION.api.aws/v1/sessions/$SESSION_ID/events/stream
```

Substitute your AWS region for `$AWS_REGION`, between `aws-external-anthropic.` and `.api.aws`, and the session's id for `$SESSION_ID`. Everything after the host, `/v1/sessions/{session_id}/events/stream`, matches the path used on the Claude API at `api.anthropic.com`. The response is the session's events as server-sent events. Anthropic's example call to this URL also sends `anthropic-version: 2026-10-21` and `anthropic-beta: managed-agents-2026-04-01`, signs the request with AWS SigV4, and includes an `anthropic-workspace-id` header.